**Marking which text is a sample document and which is its summary**

When three document–summary pairs go into one prompt, each piece needs a label. The Python prompt in the Claude Cookbook's August 2024 summarization guide, written for `claude-sonnet-5-5`, first says "Use these examples for guidance in summarizing:" and then encloses every pair in numbered XML tags. The variables `document1` and `sample1` hold the first original text and its summary:

```text
Use these examples for guidance in summarizing:
<example1>
<original1>
{document1}
</original1>
<summary1>
{sample1}
</summary1>
</example1>
```

The second pair uses `<example2>`, `<original2>` and `<summary2>`, and the third uses `<example3>`, `<original3>` and `<summary3>`.